Priya coordinates a warehouse move and keeps a spreadsheet titled "things that could go wrong." It has forty rows, no ranking, and nobody's name beside any of them. She needs to know which items matter most and who should deal with each one.

The `/risk-assessment` skill in the Operations plugin for Claude handles this job. Its purpose is to identify, assess and mitigate operational risks. It scores each risk by likelihood and by impact, which gives Priya a basis for ranking her list, and it lists mitigations with owners, which fills the empty column. To use it, she adds the Operations plugin and opens `/risk-assessment` in Claude. The skill ships with the plugin as a starting point. If an admin manages plugins at her company, the plugin may not be available to her yet.